Third-party license agreements may govern some of the data that Claude receives when it retrieves Medicare Part B coverage policies through a marketplace connector to the CMS Coverage Database. The agreements in question include the ones published at https://api.coverage.cms.gov/v1/metadata/license-agreement/. A user takes on the obligation to follow whichever agreements apply by the act of connecting to the server. This condition is attached to the CMS Coverage Connector, which appears as "CMS Coverage" in the Claude marketplace.